# Code review: a Python client for the Claude for Government gateway API

The submitted helper builds one Compliance API URL for any number of actor IDs:

```python
from urllib.parse import urlencode

def build_url(base_url, actor_ids):
    return base_url + "?" + urlencode([("actor_ids[]", a) for a in actor_ids])
```

**Blocking: the URL is unbounded.** Claude for Government release 2026.11.06.1 changed the gateway API, as a breaking change, to answer `414` when a URL is over 8 KiB or its query string has more than 256 parameters. Either condition is enough, so a longer `actor_ids[]` list has to be split across requests with both limits checked:

```python
def build_urls(base_url, actor_ids):
    urls, batch = [], []
    for actor_id in actor_ids:
        trial = batch + [actor_id]
        too_long = len(build_url(base_url, trial).encode()) > 8 * 1024
        if batch and (len(trial) > 256 or too_long):
            urls.append(build_url(base_url, batch))
            trial = [actor_id]
        batch = trial
    if batch:
        urls.append(build_url(base_url, batch))
    return urls
```

If you add other query parameters later, leave room for them in both checks.

**Watch for slow reads.** Release 2026.11.04.1 changed the API to end a long response when the client stops reading it for 30 seconds. Keep slow processing out of the loop that reads a response, so that reading never pauses that long.

**Before this client sends chat traffic.** Release 2026.11.06.1 also made a second breaking change: the gateway answers chat and token-count requests with `429` and a `Retry-After` header when too many very large requests are in progress. Claude Code retries on its own. A hand-written client like this one should read `Retry-After` and wait before it tries again.